# Errata: Corrections to Our Internal Wiki Entry on Claude Fable 5

A review found five errors in the team's wiki entry for Claude Fable 5. Each is quoted and corrected below.

**"All AWS deployments use `anthropic.claude-fable-5`."** That ID belongs to Amazon Bedrock only. Amazon Bedrock (bedrock-runtime) takes `global.anthropic.claude-fable-5`, and Claude Platform on AWS takes the unprefixed `claude-fable-5`. The unprefixed form is also correct on the Claude API, Microsoft Foundry, and Claude Models on Google Cloud, whether Google managed or Anthropic managed.

**"Claude Mythos 5 is a pricier Fable 5 that any account can request."** Claude Mythos 5 has the same specifications and the same pricing as Claude Fable 5. It is a separate offering for defensive cybersecurity workflows, and access is limited to organizations that have been verified through one of Anthropic's verification programs, such as the Cyber Verification Program.

**"Cache reads are 10% of input across the lineup."** Ten percent is the rate on Claude Fable 5. A prompt cache read costs 2.5% of the base input price on Claude Fable 5.2, Fable 5.1, Mythos 5.2 and Mythos 5.1, and 5% on Claude Opus 5.6, Opus 5.5, Sonnet 5.6 and Sonnet 5.5.

**"Add the beta header and Fable 5 can write 300k tokens."** The `output-300k-2026-03-24` beta header works with the Message Batches API. The models listed for it are Claude Opus 5.5, Opus 5, Sonnet 5.5, Sonnet 5, Haiku 5.5, Opus 4.8, Opus 4.7, Opus 4.6 and Sonnet 4.6. Claude Fable 5 is absent from that list.

**"Fable 5 reads and returns images."** Images go in one direction. Claude Fable 5 takes text and images as input and responds with text.